**The `ext-<area>` repository**

An `ext-<area>` repository, such as `ext-tasks`, is where an official Model Context Protocol (MCP) extension lives under SEP-3392 (Extension Lifecycle, created 2026-09-25). One such repository MAY group related extensions, and those extensions MAY be at different maturity stages, for instance one Experimental and another Stable. The repository's name carries no stage information, and it stays the same when an extension inside it changes stage.